**Q: I supervise a clinic and have my own review process. Will the legal-clinic onboarding tell students about my process or a generic one?**

It uses yours. The `/ramp` student onboarding skill in the legal-clinic plugin, from Anthropic's claude-for-legal repository, ends its list of verification habits with a supervision reminder. That reminder is based on the supervision style set in the clinic's CLAUDE.md, the configuration file that holds the clinic profile, and it covers what gets reviewed before it goes out and how the review happens. The skill reads the file from this path:

```
~/.claude/plugins/config/claude-for-legal/legal-clinic/CLAUDE.md
```

If the file is missing or still has placeholders, `/ramp` tells the student to ask you to run `/cold-start-interview` first.